The tokens that Ravi's credential script hands to Claude Code are valid for only two minutes. Looking at the script's log, he sees it being called about once every five minutes, so a token can go stale between calls.

Claude Code doesn't run the `apiKeyHelper` command, the setting that produces the credential for model requests, on every request. It caches the output and reruns the command after the cache lifetime, which is five minutes by default. To use a different interval, Ravi sets the `CLAUDE_CODE_API_KEY_HELPER_TTL_MS` environment variable, choosing a lifetime shorter than his tokens last.

The same variable works in the other direction. Someone whose helper is slow and whose credentials stay valid much longer can set a longer interval so that the scheduled rerun happens less often.